**How to translate one file under the Claude Code Migration Kit's rulebook**

These steps follow `templates/RULEBOOK.md` from the Claude Code Migration Kit, Anthropic's starter kit for language migrations with Claude Code. They are addressed to the implementer, the role that writes translated files.

1. **Find the output path.** The filled-in rulebook maps a source path pattern to a target path pattern. Produce one target file for each source file, and depart from that only where a rulebook rule permits it. The template also has slots for a module/package naming rule and a test file naming rule.

2. **Look up gap decisions.** The gap is filled in per migration; the template's placeholder examples are lifetimes, ownership and nullability. Implementers do not make these decisions. Read the answer from `migration/inventory.tsv`, which holds one row per site.

3. **Handle a missing row.** A site absent from the inventory counts as an inventory bug. Flag it and apply the UNKNOWN rule: translate to the most conservative representation the target offers and mark the spot `TODO(port):` with the open question. Then keep moving.

4. **Close the file with its status trailer.** Every translated file ends with a line in this format:

```
// PORT STATUS: confidence=[high|medium|low] todos=[N]
```

As an illustration, a file carrying two `TODO(port)` markers and translated with medium confidence would end as follows:

```
// PORT STATUS: confidence=medium todos=2
```

Reviewers compare the trailer with the number of `TODO(port)` markers actually in the file. Had the same file claimed `todos=1`, the undercount would be a finding.